**Q: To take one workspace off a federation rule in the Claude API, I assume it's a DELETE with both the rule ID and the workspace ID in the URL. Correct?**

Yes. The Remove Federation Rule Workspace endpoint puts both identifiers in the path, the federation rule first and the workspace last:

```
DELETE /v1/organizations/federation_rules/{federation_rule_id}/workspaces/{workspace_id}
```

Check your credentials before making the call, because Admin API keys are not accepted here. The endpoint needs an OAuth access token scoped to `org:admin`. You can get that token by running `ant auth login --scope org:admin`, or it can come from a workload identity federation rule.